When a Claude Managed Agents (beta) coordinator on `claude-opus-5-6` delegates to a worker created on `claude-haiku-5-5`, the tokens that worker uses are billed at Claude Haiku 5.5 rates. The worker also keeps its own system prompt and tool set instead of taking the coordinator's. This happens because its listing in the coordinator's `multiagent` block, called a roster entry, merely points to the separately defined agent.